Get Session Thread (Amazon Bedrock) is an endpoint in the Claude API's beta Managed Agents interface. It retrieves a single thread, meaning one execution thread inside a session that runs on Amazon Bedrock. The request uses the GET method and names both the session and the thread in its path:

```
GET /anthropic/v1/sessions/{session_id}/threads/{thread_id}
```

One call reads one thread.